`100 MB` and `2 hours` are the formal API limits on Zoom's synchronous single-file transcription call, but staying under them does not guarantee that a hosted browser flow will get its answer. According to the Zoom plugin's `scribe` skill for Claude, such a flow may time out while the upstream response is still pending. The call in question is `POST /aiservices/scribe/transcribe`, the fast mode endpoint of Zoom AI Services Scribe.